**`test_helper.rb` in the Anthropic Ruby SDK**

`test_helper.rb` in the Anthropic Ruby SDK turns on `parallelize_me!` and `prove_it!`. Every test therefore has to assert something, and classes run in parallel unless they opt out. Hand-written classes that touch `ENV`, WebMock or other process state do opt out:

```ruby
extend Minitest::Serial
include WebMock::API
```

They call `enable!` and `disable!` in `before_all` and `after_all`, and `reset!` in `teardown`. Any changed `ENV` is restored. The repository's CLAUDE.md describes the few `i_suck_and_my_tests_are_order_dependent!` classes as debt, not precedent.